**Keeping dynamic workflows off when developers use an LLM gateway**

Suppose an organization wants Claude Code dynamic workflows to stay off in sessions that go through an LLM gateway. The setting at claude.ai/admin-settings/claude-code won't achieve that, because gateway sessions can still run workflows. The admin instead uses a managed settings file or an MDM policy, repeating the key in every managed settings source the organization uses, and gives `disableWorkflows` the value `true`:

```json
{ "disableWorkflows": true }
```